**Q: I already did `claude auth login` and picked our org, but Claude Code rejects every prompt I send. I thought one login was all it took?**

Some organizations managed from the Enterprise Admin Console need two sign-ins. The second one applies if your gateway or Amazon Bedrock proxy has its own sign-in, or if Claude Code signs you in with in-app Google, Workforce Identity, or Entra ID sign-in. After `claude auth login`, start Claude Code, run this, and follow the steps:

```text
/login
```

With a gateway or Amazon Bedrock proxy that has its own sign-in, Claude Code refuses each prompt until you finish this step and tells you what to do. VS Code users whose second sign-in goes through the identity provider, Google, or Microsoft Entra ID run `claude auth login --organization-gateway` in a terminal instead.